**Q: How big can a request get before srt-proxy rejects it on its own?**

srt-proxy, the standalone HTTP proxy in Anthropic's Sandbox Runtime (srt), asks a separate process, the decider, about each request by sending it a `req` frame. It never sends a request the decider could not read. The limits are:

- 190 header values (Host apart; a name with no value counts as one)
- 64 KiB of header names and values
- 8 KiB each for `host`, `hostHeader`, `sni` and `path`
- 1 MiB for the whole `req` frame

Sizes are counted in UTF-8 bytes. A request past any of these limits is answered 400 with `X-Deny-Reason: bad_request`, and the decider is not asked.